**Q: I assumed Claude Code would throw an error if I asked for `xhigh` effort on Opus 4.6, since that model doesn't have it. What really happens?**

The session runs at `high`. When you set an effort level (the control for how much Claude reasons) that the active model doesn't support, Claude Code picks the highest supported level at or below the one you asked for. Opus 4.6 supports `low`, `medium`, `high` and `max`, so `xhigh` steps down to `high`. It doesn't round up to `max`.

Model support isn't the only limit on which levels you can use. Your organization, or your own settings, can also cap the effort levels that a model offers.